**`settingSources` / `setting_sources` and shell command hooks**

`settingSources` in the TypeScript Claude Agent SDK, and `setting_sources` in the Python SDK, affect whether shell command hooks defined in settings files are loaded. With default `query()` options, the SDK loads those shell command hooks, in addition to any callback hooks you register in code. Once you set `settingSources` or `setting_sources` yourself, you keep those hooks only by including the settings source that contains them.